The per-customer refresh rule in Claude Platform Linked billing (beta) is that a single service refreshes a customer's OAuth tokens, one refresh at a time. A service with replicas gives them a shared lock, taken before reading the customer's stored tokens and held until the new ones are stored. This keeps a used refresh token from being sent late: a resend more than 30 seconds after first use ends the customer's connection.